Tomás, who builds internal tools for a publishing house, wonders whether a formatting command is worth his afternoon. Editors can already type "convert report.pdf to markdown" to Claude, and the result is usable.

He is right that the one-liner works fine. The case for adding a prompt to his MCP server rests on consistency and quality. An MCP prompt is a ready-made set of instructions that the server supplies to clients, and when the server's author has carefully developed and tested it, users get more consistent, higher-quality results than from their own quick phrasing. For the Markdown job, Tomás would write a prompt that spells out formatting, structure and output requirements, then test it thoroughly. Editors would probably do much better with that version than with the short request.